Short-lived and generated on the server side is how the token for a Zoom Video SDK Android app should be handled, according to the partner-built Zoom plugin in Anthropic's knowledge-work-plugins repository. The plugin's Video SDK Android reference places this guidance under its heading for runtime-only values, where the token is named `VIDEO_SDK_TOKEN`.